Each call to the Compliance API's Security posture results endpoint reads a single organization and returns its current control results, meaning how its Claude settings stand against Anthropic's recommended security controls. The endpoint is meant for reporting across the organizations under a parent organization, so such a report repeats the call for every organization. The Compliance Access Key used for these calls must hold either `read:compliance_org_data` or `read:org_audit`.